A marketing agency wants an internal dashboard with one row per job run by its campaign-drafting agent on Claude Managed Agents. The developer has started designing her own table to record state, timing and attached files.

Each job is a session, a running agent instance inside an environment, and the session object returned by the API already holds these fields:

- `type`: always `"session"`
- `id` and `title`
- `status`: `idle`, `running`, `rescheduling` or `terminated`
- `created_at`, `updated_at` and nullable `archived_at`: ISO 8601 timestamps
- `environment_id`
- `agent`: the agent configuration
- `resources`: attached files, repos and memory stores
- `metadata`: user-provided key-value pairs
- `usage`: cumulative usage
- `budget`: the spend cap, when one was set at creation
- `stats`: timing statistics

She can fill the dashboard from the paginated session list and fetch a single session by ID for a detail view.